`qbo_accounting_get_ap_aging_detail` is the row-level QuickBooks report for accounts payable (AP) aging. The QuickBooks report traps file in Anthropic's Small Business plugin says that it lists every open bill and every credit as its own row with the right sign. This sets it apart from `qbo_accounting_get_ap_aging_summary`, which for the same day nets vendor credits into its aging buckets and can show a negative overdue total.